Add `--base-url` to an Anthropic CLI (`ant`) command, followed by a URL, to override the API host for that command. Because it is one of the global flags, it can accompany both plain resources such as `models` and beta ones such as `beta:agents`. The environment variable `ANTHROPIC_BASE_URL` is another way of overriding the host.

```sh
ant beta:agents list --format json --base-url https://api.anthropic.com
```